**When the standard procedure is not your procedure**

Hannah is in-house counsel at a logistics firm. Her team reviews contracts in its own order, worked out over years, and she wants Claude's help to follow that order instead of a general method.

The `legal` plugin in Anthropic's anthropics/knowledge-work-plugins repository covers contract review, but like the other plugins there it is a generic starting point. The repository's README lists adjusting workflows as one way to customize it: "Modify skill instructions to match how your team actually does things, not how a textbook says to."

Skills are the right place for this change because they hold the step-by-step workflows and best practices that Claude draws on automatically when relevant. Hannah opens the plugin's `skills/` folder, finds the instructions for the work in question, and rewrites the steps to match her team's practice.